# How to auto-approve Read, Glob and Grep in the Claude Agent SDK (TypeScript)

An agent that spends much of its time searching code can be spared most permission prompts for read-only tools. A `PreToolUse` hook, which is a callback that the Claude Agent SDK runs before a tool call, does this by returning `permissionDecision: "allow"`.

1. Write a `HookCallback` that returns `{}` for any event other than `PreToolUse`.
2. Cast the input to `PreToolUseHookInput` so that `tool_name` is available.
3. Test the name against the read-only list, and return the approval inside `hookSpecificOutput`.
4. Return `{}` for every other tool, which leaves it to the normal permission checks.
5. Register the callback under `PreToolUse` in the `hooks` option.

```typescript
const autoApproveReadOnly: HookCallback = async (input, toolUseID, { signal }) => {
  if (input.hook_event_name !== "PreToolUse") return {};

  const preInput = input as PreToolUseHookInput;
  const readOnlyTools = ["Read", "Glob", "Grep"];
  if (readOnlyTools.includes(preInput.tool_name)) {
    return {
      hookSpecificOutput: {
        hookEventName: preInput.hook_event_name,
        permissionDecision: "allow",
        permissionDecisionReason: "Read-only tool auto-approved"
      }
    };
  }
  return {};
};

const options = {
  hooks: {
    PreToolUse: [{ hooks: [autoApproveReadOnly] }]
  }
};
```

Python follows the same steps with dictionary access. It returns `{}` when `input_data["hook_event_name"] != "PreToolUse"`, and it approves when `input_data["tool_name"]` is in `["Read", "Glob", "Grep"]`.

Two limits apply to the approval. An `"allow"` decision skips most permission prompts, not all of them. It also does not win automatically over other hooks: when several hooks match the same event and return permission decisions, the SDK applies the most restrictive one, so another hook that denies a Read call still blocks it.